**`--channels` permission relay in Claude Code**

`--channels` permission relay was added in Claude Code 2.1.81 on March 20, 2026. `--channels` itself had arrived in 2.1.80 as a research preview that let MCP servers push messages into a session. With the relay, channel servers that declared the permission capability could forward tool approval prompts to the user's phone. Version 2.1.83 (March 25, 2026) then disabled `AskUserQuestion` and plan-mode tools whenever `--channels` was active.